To remove email, calendar, or document data that Claude pulled in from a Google account, delete the chat in which it was retrieved. This works because the data, which sits on Anthropic servers, is kept together with the chat it belongs to. The rule applies to whatever Claude fetched using its Google Workspace connectors for Gmail, Google Calendar, and Google Drive.